**`remoteFileDownloads` in Windows machine policy (`HKLM`)**

`remoteFileDownloads` in a Windows machine policy (`HKLM`) has an effect on the per-user policy (`HKCU`): as long as machine policy holds this key, Claude Desktop applies nothing from the per-user policy. An administrator who deploys the key as machine policy therefore moves everything in `HKCU` into the machine policy before setting it. The key controls downloads from SSH hosts and WSL Code sessions, and all devices should be on Claude Desktop 5.1231.0 or later before the rollout.